Verbose, Normal and Summary are the three view modes of the Claude Code desktop app following its April 2026 redesign. They control how much the interface shows while Claude works. The range runs from full transparency into Claude's tool calls at one end to just the results at the other, and the user chooses where on that range to sit.